A violation through one incident or a series of actions results in a specified period without contact with the people involved, both in community spaces and on external channels like social media. Unsolicited interaction with those who enforce the rules is barred too. The person is told that continued behavior has consequences, and breaking these terms may bring a temporary or permanent ban. This step is Warning, the second of four Community Impact Guidelines levels in the Code of Conduct of the GitHub repository anthropics/claude-code-playground.